**`tau2` output during a background run**

`tau2`, the CLI of Sierra's tau2-bench, buffers stdout. It also creates `results.json` up front with `"simulations": []` and populates the file only once the run finishes, so tailing either one reveals nothing about progress. For a run in the background, the τ-bench setup guide of Anthropic's "Picking the Right Model" workshop says to wait for the process to exit, for example with this loop:

```bash
until ! pgrep -f "tau2 run" > /dev/null; do sleep 3; done
```

The output file and `results.json` are read after that.